A missing ID token after signing in with Claude (beta) can come from leaving `openid` out of the request, since that scope is what produces the token. Whether the app sends its parameters in a standard request's query string or in a pushed authorization request's body, it must list one or more sign-in scopes, such as `openid email`. They go in the required `scope` parameter.